**The whole lens catalogue for a question about one tripod**

A camera rental shop includes its complete equipment guide in every Claude API request, though a typical customer asks about one item.

Moving a large reference document behind a tool or skill lets Claude retrieve sections on demand, so each call carries only what the task needs. Two situations argue against the move. If most calls consult most of the document anyway, it should stay inline, because a document in the cached prefix (the part of the prompt served by prompt caching) is cheap. And if the eval shows misses on cases hinging on rules the model now has to go looking for, such as a deposit rule, the deferral is costing quality.

Testing matters because discovery turns cost tokens too. On the workload in Anthropic's cookbook, wrapping the manual in a tool only matched the explicit-breakpoint caching configuration on cost and gave back accuracy.